**Q: Some of the clinical notes we get are pretty messy, honestly. What does the Prior Authorization Review skill do when it isn't sure it pulled the information out correctly?**

The Intake & Assessment subskill of this anthropics/healthcare skill calculates an overall confidence for clinical data extraction, which is the average of the extraction confidence scores. If that figure is below 60%, the skill tells Claude to display "LOW CONFIDENCE WARNING - Extraction Confidence: [X]%" and to list the areas where confidence is low. The user then gets three options:

1. Continue, which may result in a pend or denial.
2. Request additional documentation.
3. Abort.